# Five Wrong Guesses About the Anthropic C# SDK, Corrected

Developers new to Anthropic's official C# SDK for the Claude API tend to infer its layout from patterns. These five inferences fail.

**"The AWS client is the Bedrock client."** They are two classes. Bedrock's is `AnthropicBedrockMantleClient` in `Anthropic.Bedrock`, and `AnthropicAwsClient` lives in `Anthropic.Aws`. Each arrives in a separate NuGet package.

**"Batches and Files are sibling namespaces."** Only Files sits directly under `Anthropic.Models`: the Files API types, used with `client.Files`, are in `Anthropic.Models.Files`. Batch API types are one level deeper, nested under Messages as `Anthropic.Models.Messages.Batches`.

**"A beta type always starts with `Beta`."** `Speed` is a counterexample. It exists in `Anthropic.Models.Messages` for `client.Messages.*` calls and again, under the same name, in `Anthropic.Models.Beta.Messages` for `client.Beta.Messages.*` calls. `MessageCreateParams` is duplicated the same way.

**"`using Anthropic.Models.Beta;` imports everything beta."** It imports the shared beta constants. Beta request and response types require `Anthropic.Models.Beta.Messages`, and beta helper utilities require `Anthropic.Helpers.Beta`.

```csharp
using Anthropic.Models.Beta;           // shared beta constants
using Anthropic.Models.Beta.Messages;  // beta request and response types
using Anthropic.Helpers.Beta;          // beta helper utilities
```

**"The SDK covers only direct Messages calls."** It also integrates with the `IChatClient` interface of Microsoft.Extensions.AI, including function invocation, and it supports Managed Agents. The Managed Agents support is in beta, which a team should note before planning around it.